**Reading a `repository_writable` response**

`repository_writable` belongs to the repository errors of the Claude Tag API, which is in beta and limited to Claude Enterprise organizations. It arrives with status `400` after a Bundle update that included `read_only_repositories` and omitted `repositories`, where a newly added entry names a repository the Bundle already grants write access to. To turn that repository read-only, repeat the update with both lists. To leave write access in place, take out the entries reported in `error.details.repositories`.